**`requestTarget` and `normalizedRequestTarget` in srt**

`requestTarget`, `normalizedRequestTarget` and `requestTargetIsAmbiguous` arrive in the second argument of the `filterRequest` callback in the Anthropic Sandbox Runtime (srt). They give the target as spelled, its normalised form and whether it is ambiguous; `request.url` already has dot segments resolved and is not the spelling. While `filterRequest` is set, the target goes upstream byte for byte as the client spelled it, except under `"normalize"`. In every mode a `#` fragment is cut off first, while `%23` is data and stays. Not ambiguous are `//` after the first segment, `%2F`, `;` parameters, dots in the query and an empty query.